**Sent five repos to a Claude Tag Bundle, got a 503, and now three of them show up in the list. How is that possible?**

That outcome is one of the known ones. After a `503` on a Bundle's repositories, the Claude Tag API (beta, limited to Claude Enterprise organizations) might have stored part or all of the change. The cause is that GitHub failed or refused Claude's requests, or that Anthropic couldn't complete a check, and the response doesn't say what was saved.

Reading the list again, as you did, is the correct first step. If you still need the change, retry with exponential backoff, meaning a longer wait after each failure. Put a cap on the attempts, because some causes last, such as a GitHub organization in the Bundle that blocks Claude's GitHub App.